**`aws ecs create-service` for Claude apps gateway**

`aws ecs create-service` starts Claude apps gateway, the private endpoint for Claude Code sessions, in the worked AWS example, which is not a supported production deployment. The service uses the Fargate launch type, a desired count of 1, a 60-second health check grace period, and private subnets with no public IP. Its deployment circuit breaker rolls back a deployment whose tasks keep failing. The variables hold the private subnets, the gateway's security group and the target group ARN:

```bash
aws ecs create-service --cluster claude-gateway --service-name claude-gateway \
  --task-definition claude-gateway --desired-count 1 --launch-type FARGATE \
  --deployment-configuration "deploymentCircuitBreaker={enable=true,rollback=true}" \
  --health-check-grace-period-seconds 60 \
  --network-configuration "awsvpcConfiguration={subnets=[$(echo $PRIVATE_SUBNETS | tr ' ' ',')],securityGroups=[$GW_SG],assignPublicIp=DISABLED}" \
  --load-balancers "targetGroupArn=$TG_ARN,containerName=gateway,containerPort=8080"
```